Priya runs staff training at a logistics company and wants to read how one conversation unfolded from start to finish. A colleague ran it in a Claude app on his own laptop while signed in with the company's organization account. She has the session's identifier, and she asks an engineer how to get the actual exchange in a readable order.

The engineer points to Anthropic's Compliance API, where such a conversation is called a local session. Its transcript comes from this endpoint:

```
GET /v1/compliance/apps/sessions/local/{local_session_id}/messages
```

The request reads one local session's transcript, with the session's identifier in place of `{local_session_id}`. By default the order is oldest-first, so the earliest message comes at the top. That default matches what Priya wants, and the engineer does not need to reverse the messages before passing them on.